`AuthorizationToken` and `VaultIDs` are the two places where GitHub credentials enter a Claude Managed Agents session in the Go SDK. `AuthorizationToken` belongs to the repository resource, the entry that mounts a repository into the session. `VaultIDs` attaches a vault, a credential store, and that vault holds the credential for the GitHub MCP server. Both are set within `anthropic.BetaSessionNewParams` for `client.Beta.Sessions.New`.

```go
VaultIDs: []string{vault.ID},
Resources: []anthropic.BetaSessionNewParamsResourceUnion{{
    OfGitHubRepository: &anthropic.BetaManagedAgentsGitHubRepositoryResourceParams{
        URL:                "https://github.com/org/repo",
        MountPath:          anthropic.String("/workspace/repo"),
        AuthorizationToken: "ghp_your_github_token",
    },
}},
```